A music-school scheduling product routes two features through one helper function, which stamps the same identifier on every Claude request. One feature summarizes attendance and is classified as non-promptable. The other is a lesson-planning chat, classified as promptable. The company offers Enterprise Frontier Safeguards (EFS) to the schools, which are its end customers.

That identifier belongs to a shared user profile. On Claude Platform, a shared profile marked as non-promptable is allowed for the attendance summaries, apart from schools that must be eligible for EFS. It carries a cost: a restriction or ban on the profile affects every school it covers. The chat traffic can't use it at all. A promptable offering's traffic must not go under a shared user profile, even when one product contains both kinds of offering. The helper should send chat requests under each school's own profile.